Skill 9 (Meta-Framework) of the scientific-problem-selection skill, part of the bio-research plugin in Anthropic's knowledge-work-plugins repository, gives four pieces of advice for conversations with collaborators. The researcher shares the 1-page summary from Skill 8 (Integration), highlights where the collaborator's expertise fits using Skill 4 (Parameter Strategy), shows the risk mitigation plan from Skill 2 (Risk Assessment) and discusses impact potential from Skill 3 (Impact Assessment).